Send-then-stream is the wrong ordering for a Claude Managed Agents client. In the TypeScript sketch below, `sendMessage` and `openStream` are helpers that send a message and open the session's SSE connection:

```ts
// Wrong - events emitted before the stream opens never arrive on it
await sendMessage(sessionId, text);
const stream = await openStream(sessionId);
```

Whatever the session emits between those two calls, fast status transitions included, is never delivered on that stream. Listing the session's events with `GET /v1/sessions/{id}/events` is how to read them.